Every week a dog groomer types nearly the same answers about appointment times and what a visit includes. She would prefer to approve those replies than compose them. The inbox-manager skill in Anthropic's Small Business plugin has a bucket for this, called "Drafted." An email goes there when a reply is written and waiting for the owner's yes, and the skill's triage rules say most mail lands in it. Typical contents are routine customer questions, scheduling back-and-forth, supplier confirmations and asks the owner has answered a dozen times before. The owner's job on this bucket is to skim and approve, not to think. The groomer reads down the waiting replies and says yes to the ones she wants sent.